**I'm drafting my first MCP proposal and it goes to the Core Maintainers soon. Do I have to bring a conformance test with me?**

You don't have to, but SEP-2484 (created 2026-03-27) encourages it. Under that Model Context Protocol process rule, authors may draft a conformance scenario, meaning executable checks of the proposal's normative requirements, before Core Maintainer review. The encouragement is strongest for SEPs with complex behavioral requirements.

Writing the test while drafting forces you to be precise in your MUST and MUST NOT language, and it exposes edge cases that prose tends to gloss over. It stays optional because a small SEP may not justify the upfront effort, and a test for a rejected SEP is wasted work. For Standards Track SEPs that change observable protocol behavior, the hard requirement arrives later, before `Final`.